**Sitting avatar, need her standing. Edit or regenerate?**

Edit, in most cases. According to the QuickDesign skill's guidance for UGC (creator-style) video, an edit-style prompt to `nano-banana-2`, one that modifies the uploaded avatar image `@Image1` rather than rendering a new one, usually still works for a complete pose change. The skill's example is:

```
Edit @Image1 to change her pose from sitting to standing in the same room
```

Compose-style prompting, which asks the model for a fresh frame based on the references, is the fallback. The skill reserves it for a pose change so dramatic that preserving the original pixels isn't possible anyway.